**Translating `managed-settings.json` into a profile or registry policy**

Administrators who manage Claude Desktop on 3P devices with macOS profiles or the Windows registry can deliver Auto mode classifier rules that way. On macOS, keep the key names from `managed-settings.json` in a Claude Code configuration profile, turning nested settings such as `autoMode` into dictionaries and lists such as `environment` into arrays. On Windows, no conversion is needed: the JSON itself goes into a registry value named `Settings`, found under `HKLM\SOFTWARE\Policies\ClaudeCode`.